**Q: We don't have a design system in Claude Design yet. Should I create it in Claude Code or in a regular chat?**

Both work, and the better choice depends on what you already have. Anthropic says that creating a design system with Claude Code works best for organizations with existing React design systems. Creating one in any conversation with Claude works best for brand design systems made up of fonts, colors, and brand guidelines.

A team with a React design system would therefore start in Claude Code, while a team working from a brand guide would start in a conversation. In Claude Design, each design system becomes an artifact that Claude can use in any conversation, including in Claude Code.